**Q: I was reading through the list of Claude Code's bundled mods and `hipaa-default` caught my eye. What does it stop, and when is it active?**

`hipaa-default` is one of the seven mods (plugins built on a hooks module) that ship inside Claude Code. It acts on calls that a plugin or a settings hook makes on its own, and refuses them with no prompt in two cases: a call to an MCP or connector tool that an administrator blocked, and a call to any tool, file or process where a managed deny rule covers the call. The exception is a plugin or hook that is the organization's.

For an organization under HIPAA, `hipaa-default` is seated first of all, unless the managed `enabledPlugins` setting turns it off.